Teams that run pipelines on GitHub Actions, GitLab CI, Azure DevOps, Jenkins, BitBucket or JFrog can have pipeline configurations generated for any of those six systems. An example request is "Add NightVision scanning to my GitHub Actions pipeline". The skill responsible for producing these configurations is CI/CD Integration, part of the NightVision plugin listed in the Claude plugin marketplace.